**Glossary: interrupt, pause, archive and delete in Claude Managed Agents (beta)**

The same verb has different effects depending on the resource that it is applied to.

**Interrupt (session).** The `user.interrupt` event, sent by itself as the first step in stopping an agent. The model response ends immediately, though a tool call in progress can complete first. The session becomes `idle` and picks up again at your next message. An open workflow run can hold it in `running`, because an interrupt ends no run; a `user.message` asking the agent to stop its runs is needed too. Work already done and data already sent are not reversed.

**Pause (at a budget).** A session that hits its spending cap pauses, and so does each of its threads. A deployment budget gives that same cap to each session the deployment starts, one by one. Until the cap is reached, a budget restricts none of the agent's actions.

**Pause (deployment).** New scheduled runs stop, while manual runs remain possible. Pair it with an interrupt when stopping a scheduled agent.

**Archive (deployment).** The schedule ends permanently. After either a pause or an archive, sessions already running carry on.

**Archive (agent).** The agent's running sessions are not stopped.

**Archive or delete (vault or credential).** The secret leaves running sessions without a restart, possibly after a delay. The sessions themselves continue.

**Archive (session).** History is preserved and new events are blocked.

**Delete (session).** The record, the events and the sandbox are removed for good.

A running session accepts neither of the last two operations, so wait until it is `idle`. Archiving an agent, pausing or archiving a deployment, and archiving or deleting a vault or credential all leave active sessions in need of their own `user.interrupt`.